A graduate student is hunting for a cell type that makes up only a small fraction of her tissue sample. She fears that cleaning out low-quality cells will also remove the cells her project depends on.

The single-cell-rna-qc skill, part of the bio-research plugin in Anthropic's knowledge-work-plugins GitHub repository, lists being permissive with filtering as its first best practice for single-cell RNA-seq quality control (QC). Its default thresholds intentionally retain most cells, and the stated reason is to avoid losing rare populations. She can run the standard pipeline without overriding any threshold:

```bash
python3 scripts/qc_analysis.py input.h5ad
```

The `--help` option shows the current default values. Besides the filtered dataset, the script saves `<input_basename>_with_qc.h5ad`, the original data with QC annotations preserved.